Once a Claude API eval grows past a few hundred cases, each case can still get individual review by handing the job to a language model. Every case goes into its own isolated call under a tightly written audit prompt, the model returns a verdict in structured form, and the verdicts are then combined. The expense scales with the set, at about one cheap-model call per case. This technique is the per-case LLM auditor, the third tier of a case-set audit.